**The capability zone of Next Token Prediction**

The capability zone is the set of tasks that resemble patterns a generative AI model has seen many times. Claude Academy's AI Capabilities and Limitations course uses the term when teaching Next Token Prediction, the mechanism by which a model writes word by word according to what tends to follow what. Summarizing, reformatting and explaining common concepts all fall inside this zone. Output there tends to be smooth, confident and largely accurate.